**Q: Even a short action item can give away what legal is worried about. Am I right that the product-legal launch review is supposed to reword those before they reach the ticket?**

You are. The launch-review skill in Anthropic's claude-for-legal repository has Claude write a redacted, non-privileged comment for the launch tracker, listing the conditions for shipping. If a condition's phrasing would leak the underlying legal theory, Claude is told to rewrite it as the action to take. In the skill's own example, "retaliation risk" becomes "route to GC before term date." The first wording names the legal concern, while the second tells the reader only what to do and by when.